**What does "resource principal not found" mean when signing in from Claude Desktop?**

*New to Entra. I created an app registration for our Claude Desktop bootstrap server, and sign-in fails with `AADSTS500011`, "resource principal not found". Did I skip a step?*

Probably one: giving the app registration an Application ID URI. When Entra ID returns `AADSTS500011` during the sign-in that Claude Desktop performs for a bootstrap server (the HTTPS endpoint that your organization hosts to return each user's configuration), the likely cause is that the registration has no such URI.

Open the app registration in Entra, go to **Expose an API**, and set an Application ID URI there. Then try the sign-in from Claude Desktop again.